An engineer at a property management firm runs a go-between server that reaches an outside calendar provider with one fixed app identity. Any assistant that registers itself on the fly gets sent straight to the provider's login, because he figures the provider will handle permission.

His design is an MCP proxy server with a static client ID, and the self-registering assistants are dynamically registered clients. The Model Context Protocol (MCP) authorization specification (2026-07-28) says such a proxy MUST obtain user consent for each dynamically registered client before forwarding to third-party authorization servers. He adds his own consent step, once per client, ahead of the hand-off. The calendar provider's authorization server may still require additional consent. The rule counters confused deputy attacks, in which attackers use stolen authorization codes to obtain access tokens without user consent.